Before the operations team adds a new tool, Tomasz, who keeps the company's software list, wants two things written down: whether anyone has checked who made it, and how it is classified. The request on his desk is for the Pigment plugin in the Claude marketplace.

The marketplace page answers both questions. The plugin's developer tier is Verified. On the marketplace, Verified plugins come from developers whose identity Anthropic has verified, so Tomasz can record that Anthropic has confirmed who the developer is.

For the classification, the Pigment plugin appears under two categories: Data and Databases. Tomasz enters "Verified" as the tier and both categories in his list, alongside a note that the plugin analyzes business data and builds planning models in a Pigment workspace.